The periodic-update sentence is the system prompt alternative to a harness reminder, the mid-turn system message that asks Claude Fable 5.2 for a status line after several silent tool calls. Its exact wording is:

```text
Every few tool calls, give the user a one-line update on where things stand.
```

It is intended for setups where the harness can't add the reminder or the platform has no mid-conversation system messages. In Anthropic's testing on workflow automation tasks, it cut most long silent stretches. Add it in new conversations only, since changing `system` on a resumed conversation can fail the prefix check with a 400 error.